**Why does my skill's description show `&lt;branch&gt;` instead of what I typed?**

*I wrote a small deploy skill for Claude Code and the description has weird ampersand codes in it. My `SKILL.md` looks like this. Did I break the YAML?*

```yaml
---
description: Deploy <branch> to staging
---
```

Your YAML isn't the cause. Claude Code displays the characters `<` and `>` as `&lt;` and `&gt;` when they appear in a skill's `description` or `when_to_use` frontmatter field. Frontmatter is the YAML block at the top of `SKILL.md`. A placeholder such as `<branch>` in either field therefore comes out as `&lt;branch&gt;`. To get a readable placeholder, write it as `[branch]` or move it to an `argument-hint` line.